**Worst case for a scheduled deployment if I migrate late?**

*I'm out the week our model retires. I figure we lose a run or two, and it picks up again when I update the agent. Acceptable risk?*

It's more than a missed run. In Claude Managed Agents (beta), once the model is retired, the scheduled deployment's next run fails and the deployment stops starting sessions.

Updating the agent isn't the full remedy either, because a scheduled deployment keeps the old agent version. You need two steps: update the agent to a supported model, resending the model settings you want to keep, and then move the deployment to the new agent version. Nothing switches the model for you, so do both before you leave, ahead of the retirement date on the Model deprecations page.